**Q: Deleting old tool results from my messages array invalidated thinking blocks on the Claude API. Wouldn't server-side context editing cause the same problem, since it removes the same content?**

It would not. Some Claude models run the preserved-thinking check (Anthropic's Preserved thinking page lists which), and that check compares the conversation as you sent it. Server-side context editing, which clears old tool uses or thinking, and server-side compaction, which summarizes and continues, leave what you sent unchanged, so neither counts as an edit. The same trim performed in your client changes the sent history and does count. On models that run the check, context editing is therefore the safe way to clear old content. Keep clears infrequent, because each one rewrites the prompt cache.